**Reading `pattern=foreign_prefix`**

`pattern=foreign_prefix`, paired with `kind=unrelated`, identifies a thinking block that came from another conversation. It arises under the Claude API's preserved-thinking check, which on models such as Claude Fable 5.2 and Claude Sonnet 5.5 requires each block's signature to match the conversation it is replayed in. This failure is not a prefix edit, so hunting for a changed system prompt or a trimmed message is the wrong approach. It points to a session-keying bug, and correcting the key is the fix.